Before sending a Claude API request that includes the code execution tool, an application can confirm that the chosen model accepts the tool. The similarly named top-level `capabilities.code_execution` value is the wrong place to look, since it describes whether sandbox code can call other tools in the request (programmatic tool calling). The answer is in the model's Models API data, under `capabilities.server_tools.code_execution.supported`.